**Q: Oops, my loop appended a second `user` entry before any reply came back, so there are two in a row. Will the Claude Messages API reject the request?**

It won't. Back-to-back messages with the same role are valid, and the API treats them as one combined turn. This request, written with the Anthropic Python SDK, is fine:

```python
response = client.messages.create(
    model="claude-opus-5-6",
    max_tokens=1024,
    messages=[
        {"role": "user", "content": "Here is my draft title: Rainy Days."},
        {"role": "user", "content": "Can you make it punchier?"},
    ],
)
```

The two `user` entries count as a single user turn. Two `assistant` messages in a row are handled the same way. A separate rule still applies to the start of the list: the first message must be `user`.